**Q: Our Agent Skills module already sets up `CodeExecutionTool20260521`. I'm starting programmatic tool calling in the same C# solution, so I was going to copy that setup. Same class?**

The two features are paired with different dated classes in the Claude API C# SDK. Programmatic tool calling is built on `CodeExecutionTool20260120`, while `CodeExecutionTool20260521` is the one listed for Agent Skills. Change the class when you copy the code.

Two more types complete the set for programmatic tool calling: `ToolResultBlockParam` and `ContentBlockParam`. What you can carry over is the client path. Both features are non-beta, so requests go through `client.Messages.*` with the types from `Anthropic.Models.Messages`, and none of the three class names takes a `Beta` prefix.